**Limiting Claude's searches to chosen websites**

A developer using Claude on Google Cloud's Vertex AI may want web searches to cover only certain sites, such as nih.gov, and nothing else. The way to do that is to list the permitted domains in the schema of Claude's built-in web search tool, as in this Python dictionary:

```python
web_search_schema = {
    "type": "web_search_20250305",
    "name": "web_search",
    "max_uses": 5,
    "allowed_domains": ["nih.gov"]
}
```

The last field, `allowed_domains`, is what restricts the searches to the domains it names.